A limit and an ordinary speed change do different jobs on a Claude API workload, so a measured latency search grades them differently. For a limit, the evidence is that quality held, reported with the count of tasks the limit ended and the worst case that now applies. For any other change, the evidence is a reduced wait on the metric the user chose. Either kind, once it shows its evidence when measured by itself against the baseline (the current setup), receives the status "kept".